Generating a discounted cash flow model (DCF), a leveraged buyout model (LBO), a merger model or an operating model falls under "Develop financial models" in one Claude Marketplace listing, as do trading comps, transaction comps (comps meaning comparables) and forecasts. The product that lists these outputs is Rogo, a finance research platform that is powered by Claude.